Eight weeks is the average time between a customer's first conversation and a production deployment that shows measured savings, as reported in an Anthropic case study. A second average, roughly 40% of team capacity freed in enterprise procurement, supply chain, and retail operations through less manual work, is the vendor team's estimate. Both numbers describe Duvo, which builds its enterprise operations agents on Claude.